"Which Java dependency gives us the Agent SDK?" asks the lead engineer at a car-rental firm. Her team plans an assistant that checks vehicle availability and extends bookings by calling the firm's own Java methods, and the whole stack runs on the JVM.

No such dependency exists so far, because the Agent SDK is not yet available for Java. The Java SDK supports two things: the Claude API, and tool use with annotated classes, which is in beta. Tool use means letting Claude request actions such as an availability check.

The team therefore designs the assistant around what Java does offer. Ordinary requests go through `client.messages()` with types from `com.anthropic.models.messages`, and beta-endpoint requests go through `client.beta().messages()` with types from `com.anthropic.models.beta.messages`. If they choose annotated classes for the booking tools, the plan records that this support is still beta.